Priya wanted to look at what a member of yesterday's agent team had been doing, so she reopened that former teammate's session herself with `claude --resume`. Now she wants it closed, but the session's tool result shows `Only a teammate can approve a shutdown request, and this session is not running as one`.

Claude Code accepts a shutdown approval only from a session that is running as a teammate, and it refused this one. Nothing was sent. For a former teammate that she resumed on her own, Priya ends the session directly by typing this at its prompt:

```text
/exit
```

This advice applies to the resumed session. A teammate that is still running in a team is stopped differently, by asking the lead to shut it down.